Claude Academy's example prompt for a grant tradeoff chart in Claude.ai reads: "I'm planning grant submissions for next year and there are a lot of funders to choose between. Can you show me the tradeoffs in a way I can actually see — like, which ones are long shots for big money versus safer bets for smaller awards? Flag anything with a deadline coming up soon." It sets out the situation, asks Claude for a visual of the tradeoff and requests that near deadlines be marked.